Adding a plugin marketplace and installing a plugin are separate shell commands in Claude Code. Registering the catalog takes `claude plugin marketplace add <source>`, and installing from it takes `claude plugin install <plugin>@<marketplace>`. A shorter spelling that drops the word `marketplace`, namely `claude plugin add <source>`, does neither job, because it doesn't exist; the `claude` binary rejects it with `error: unknown command 'add'`.